**What a hand-written Claude API request needs for an experimental feature**

Picture a service that sends `POST /v1/messages` directly, with `Authorization: Bearer YOUR_API_KEY`, `anthropic-version: 2026-10-21` and `content-type: application/json`. To use an experimental feature, the developer first looks up that feature's documentation, which gives the precise beta name. That name then becomes the value of one more header, `anthropic-beta`. For the context editing beta, the result is:

```http
POST /v1/messages
Authorization: Bearer YOUR_API_KEY
anthropic-version: 2026-10-21
anthropic-beta: context-management-2025-06-27
content-type: application/json
```